**`initSDK`**

`initSDK` is the initialization call in the React Native integration of the Zoom Meeting SDK. According to the lifecycle recommended by the Zoom plugin for Claude, a partner-built plugin in anthropics/knowledge-work-plugins, it runs once and is given `jwtToken`, `domain` and logging options. It is the second step of the flow, following the step in which the app wraps its tree with `ZoomSDKProvider`.